**Q: I came across `@anthropic-ai/google-cloud-sdk` on npm. What does it actually connect to, and is it a cut-down version of the API?**

It is Anthropic's TypeScript library for Claude Models on Google Cloud (Anthropic managed). That offering is the first-party Claude API, served through Google Cloud. Nothing is trimmed from the interface: the package exposes the full Anthropic API surface.

The part that is specific to Google is authentication. Requests from `@anthropic-ai/google-cloud-sdk` are authorized with a Google bearer token, meaning a Google access token sent in the `Authorization` header. Pick this package if you want to call the first-party Claude API from TypeScript through Google Cloud using Google credentials.